Integration challenges at 46%, data quality requirements at 42% and change management needs at 39% were the issues that leaders had to address while scaling AI agents, according to a late-2025 survey of technical leaders. Anthropic cited these figures in arguing that adoption itself was no longer the open question for 2026 and that strategic scaling was. The argument appears in its 2026 State of AI Agents Report.